**Decision guide: compaction or tool-result clearing for a long-running agent on the Claude API**

The Claude API offers two context edits that shrink an agent's window during a task. Compaction (`compact_20260112`) swaps the older conversation for a model-generated summary. Tool-result clearing (`clear_tool_uses_20250919`, used with the `context-management-2025-06-27` beta) swaps old tool output for a placeholder. To choose between them, look at what is filling the window.

*Mostly tool output that can be fetched again?* Pick tool-result clearing. It costs less than compaction, and nothing is truly lost, since the agent can repeat the call whenever it needs the content. Among the three context-engineering primitives (compaction, clearing, and memory, which is note-taking to persistent external storage), clearing is the least expensive: it runs no inference and only edits the message list.

*Mostly dialogue and reasoning?* Pick compaction. No tool call can bring back a user's earlier remarks or the agent's own reasoning, so that material has to be condensed and kept. Compaction is the general-purpose option: it covers conversation and tool results alike, and it keeps the agent going in situations where it would otherwise be cut off or swamped.

*What kind of loss is acceptable?* The two fail differently. Clearing removes a result whole, and its content is absent until the agent re-fetches it. Compaction retains the substance in compressed form but gives up the exact wording and fine detail.

*Does the work have to carry over to another session?* Compaction does not provide that. It offers no cross-session persistence and no verbatim fidelity on specifics; persistence across sessions is the job of memory.